Requests from a Python application keep the same Claude API version even after Anthropic introduces a newer one, as long as the application stays on its current client line. The version they use is the one that was current when that line first came out. Installing a later minor release of the `anthropic` package leaves it unchanged. The thing that determines the API version is the major version of the Anthropic Python SDK, the first number in a release such as 2.0.0.